Every preview environment of a travel-booking app registers its own address for Anthropic's alerts, and nothing removes the registrations afterward. One day the registration step begins to fail with a `400`, although the request looks the same as always.

The pipeline has hit a limit of organization webhooks, a Claude API beta (header `webhooks-2026-10-07`). An organization can have at most 32 organization webhook endpoints, and a request that would exceed 32 returns `400`.

To find leftovers, the team lists the endpoints with the Python SDK, which sends the beta header:

```python
client = anthropic.Anthropic()

endpoints = client.beta.organization.webhooks.list()

for endpoint in endpoints:
    print(f"{endpoint.id}: {endpoint.url} ({endpoint.state})")
```

Each stale endpoint can then be removed with `DELETE /v1/organizations/webhooks/{webhook_endpoint_id}`. Adding that delete request to the environment teardown step keeps finished previews from using up the 32 places.